**Q: One of our people never quits Claude Desktop. If I change `skillCreationEnabled` in the Claude apps gateway policy, will she just stay on the old settings forever?**

Not forever. `skillCreationEnabled` is one of the settings that needs a restart. Once her open Claude Desktop finds the changed policy, in a check that runs every 10 minutes by default, it shows a **Relaunch Claude Desktop** card in the sidebar. She keeps the previous configuration until the app restarts.

After 24 hours by default, Claude Desktop shows a restart dialog and then restarts on its own after 2 minutes of inactivity. You can shorten the 24 hours with `relaunchEnforcementHours` in the policy's `desktop` block, which needs Claude Code v2.1.260 or later on the gateway server and Claude Desktop 1.40609.0 or later.